**I ran `kill -KILL -1` in the sandbox pod and it's still `Terminating`. What's the last resort on self-hosted Claude Managed Agents with Kubernetes?**

Powering off the node's machine. A pod that remains in `Terminating` may still be executing code, and when its node isn't `Ready` there is no time limit on that. Cutting power stops it.

The side effects reach beyond your session. The other pods on that node end too, and their commands can run a second time. Every session on the node waits until the node is either repaired or deleted.

If waiting isn't acceptable, keep to this order: power off the machine first, and delete the node only once that is done. Then revoke and replace the credentials the sandbox could read.